**What is `work.secret`, and can I leave it off?**

*I'm trimming arguments in a Python webhook handler for a Claude Managed Agents self-hosted worker (beta). The environment key is already passed, so the secret seems like extra.*

Leave it in. `work.secret` is a per-session secret, and `handle_item()` needs it to mount the session's memory stores. Your handler claims each work item itself, so forwarding the secret is your handler's job:

```python
await client.beta.environments.work.worker(workdir="/workspace").handle_item(
    work_id=work.id,
    environment_id=environment_id,
    session_id=work.data.id,
    environment_key=environment_key,
    work_secret=work.secret,
)
```

The argument is `work_secret` in Python, `workSecret` for `handleItem()` in TypeScript, and `WorkSecret` for `HandleItem()` in Go. A worker that polls with `run()` (`Run()` in Go) is different: it already has the secret, so nothing needs forwarding there.